**How To Intervene in the Claude SDK Tool Runner Without Replacing It**

The tool runner is the beta SDK helper that drives Claude's tool-calling loop on the Messages API. Every iteration hands your code the assistant message before any tool executes, so you can change what happens next. These controls are SDK helper features, and you will not find them as separate API request parameters.

**Catch a tool error.** Use `generate_tool_call_response()` in Python or `generateToolResponse()` in TypeScript to look at the tool result before Claude receives it. If an inventory lookup has failed, for instance, you can end the run early or deal with the failure in your own code.

**Change a result.** A tool result can be mutated before it is returned to Claude. Typical edits are adding `cache_control` so that prompt caching applies, or transforming the output into a different form.

**Retry one turn with new parameters.** Parameters can change from turn to turn. When a response was truncated, raise `max_tokens` and run that turn again.

**Cap the loop.** Set `max_iterations` to bound the loop as a whole.

| Goal | Runner mechanism |
|---|---|
| Inspect a result for errors | `generate_tool_call_response()` / `generateToolResponse()` |
| Enable prompt caching on a result | Add `cache_control` to the result |
| Recover a truncated turn | Increase `max_tokens` and re-run |
| Bound the run | `max_iterations` |

Human-in-the-loop approval is the exception among these control needs, and the manual loop is the recommended way to implement it.